To get an answer after CAIS's assistant, CAISey, has listed several households and asked which is meant, Claude sends a single reply in that thread, provided exactly one listed name matches. The reply holds only the household's name in CAISey's own wording, and CAISey goes on to answer the original question. Claude is not deciding who the client is by doing so, since the household was already handed to it and the reply merely points CAISey at the record bearing that name. That reasoning and the rule both appear in the CAISey file of the Claude for Financial Advisors plugin.